A technical cofounder has a rough demo of an AI agent that reconciles invoices for small retailers. It runs on his laptop, a pilot customer is waiting, and he needs a version that can run code and call tools in production.

Claude Managed Agents is the product that Anthropic presents to startups for this job. It lets them create their own production agents with three capabilities: MCP (the Model Context Protocol), code execution, and tool use. On timing, Anthropic's claim is that teams can go from prototype to deployed agents in days, which is the step he is facing. Claude Managed Agents appears on the Claude Startups page as one of three products for startups, alongside the Claude API and Claude Code.